**Q: My MCP tool looks up documents in a Python dict. What should it do when it gets an ID that isn't there?**

Check for the ID and raise an exception inside the tool function. Here is the pattern from a document-reading tool written for version 1 of the MCP Python SDK, where `docs` is an in-memory dictionary mapping document IDs to content strings and `doc_id` is the tool's parameter:

```python
if doc_id not in docs:
    raise ValueError(f"Doc with id {doc_id} not found")

return docs[doc_id]
```

The check runs before the lookup, so `docs[doc_id]` is only returned for a valid ID, and the `ValueError` message states which ID was missing. Handling edge cases like this one is a recommended part of defining tools with the MCP Python SDK.